Expense reimbursements at a nonprofit take weeks. Each claim passes through several approvals, and the program coordinator who fields the complaints suspects that claims pile up at one particular desk. She wants help working out what to fix.

In the Operations plugin for Claude, the skill that analyzes and improves business processes is `process-optimization`. It is triggered by everyday complaints about how work flows. The trigger phrases in its marketplace description include "this process is slow", "how can we improve", "streamline this workflow", "too many steps", and "bottleneck".

Her own way of describing the trouble already matches that list. With the Operations plugin added from the Claude plugin marketplace on claude.com, she could write, "Our reimbursement approvals have too many steps, and I think there is a bottleneck." That sentence contains two of the phrases that trigger `process-optimization`.